**What does the config look like for rolling out our own Claude Code mod from a folder on each laptop, running first?**

A mod is a plugin that runs code inside Claude Code. This `managed-settings.json` deploys one named `acme-guard`:

```json
{
  "extraKnownMarketplaces": {
    "acme-tools": {
      "source": { "source": "directory", "path": "/opt/acme/claude-plugins" }
    }
  },
  "enabledPlugins": { "acme-guard@acme-tools": true },
  "prependPlugins": ["acme-guard@acme-tools", "sec-default@builtin"]
}
```

The `path` is the absolute path of the directory containing `.claude-plugin/marketplace.json`, which must list the plugin by a relative path. `enabledPlugins` turns the mod on for every user who receives the settings. Claude Code follows the order in `prependPlugins`, so your mod runs first and the built-in guard (`sec-default@builtin`) second, both ahead of users' mods. Have device management copy the directory to each machine, and make it and every directory above it writable only by an administrator.